**Q: In Claude apps gateway sessions, who decides which version `opus` or `sonnet` means? I thought it was tied purely to the Claude Code release I have installed.**

That changed in Claude Code v2.1.352. In that release, the `opus` and `sonnet` aliases in Claude apps gateway sessions began resolving to versions that the gateway sets. An alias is a short name that selects a model without a version number, and in these sessions the gateway supplies the version. The effect showed in v2.1.354: `opus` moved to Opus 5.6 and `sonnet` to Sonnet 5.6, but gateway sessions got those models only after the gateway offered them.